**Q: Claude Code used to block commands with a long `sleep`. Now they run, but my `PostToolUse` hook sees almost no output from them. What's going on?**

Both effects came from Claude Code 2.1.349 (December 16, 2026). That release changed commands with a long `sleep` to run instead of being blocked, on every provider. Such a command moved to the background at its timeout, or when you sent a message. The same release changed `PostToolUse` hooks, the hooks that follow a tool call, to get little or no output from a `sleep` command that moved to the background. One setting avoids this:

```bash
export CLAUDE_CODE_DISABLE_BACKGROUND_TASKS=1
```

Be aware of the cost: the variable turns off all background tasks, not only the backgrounding of `sleep` commands.